**Letting Opus 4.8 continue when Claude Fable 5.2 declines**

Two additions to a Messages API request make Opus 4.8 pick up a request that Claude Fable 5.2's safety classifiers decline. The first is a beta header, `anthropic-beta: server-side-fallback-2026-07-01`. The second is an array of objects with a `model` key, placed at the top level of the body under the name `fallbacks`. Together they enable refusal fallbacks.

```json
{
  "model": "claude-fable-5-2",
  "max_tokens": 16000,
  "fallbacks": [{"model": "claude-opus-4-8"}],
  "messages": [{"role": "user", "content": "Hello"}]
}
```